A university lab runs self-hosted Claude Managed Agents on Docker Compose and made the server trust the campus certificate authority by mounting a `ca.pem` file. The lab's developer has customized the Compose setup and is preparing an upgrade. He wants the campus mail relay to stay trusted.

Two details apply. The first concerns the mount to `/etc/cma-server/ca.pem`, which he uncommented in `docker-compose.yml`. If the `cma-server` service has its own `volumes:` list, the mount must be added to that list too.

The second concerns upgrades. At each one, he copies `ca.pem` over and repeats the `docker-compose.yml` edits before starting the new stack. That means uncommenting the mount again and, where it applies, adding it to the service's own `volumes:` list. These steps matter because alert emails need an SMTP certificate that the server trusts.